An agent gets both raw capabilities and an opinionated playbook for using them well when a provider publishes a skill alongside its Model Context Protocol (MCP) server. On April 22, 2026, Anthropic described this as increasingly common. In Claude, such a skill was listed in Anthropic's web directory next to the provider's connector, and the providers Anthropic named as doing so included Canva, Notion and Sentry.